`pyvar-liquidity-risk`, the skill in the Pyvar Liquidity Risk plugin for Claude, runs a set of 40 liquidity-risk functions from pyvar. Its Claude marketplace listing names several of the topics those functions handle: LCR (liquidity coverage ratio) and NSFR (net stable funding ratio), classification of HQLA (high-quality liquid assets), cash-flow ladders, stress scenarios, survival horizon, intraday liquidity and funding concentration. These named topics are examples drawn from the set and should not be read as a full inventory of the 40 functions.